In the `claude-security --tui` view, `q` is the key for quitting a Claude Security scan that is still running. The view asks for confirmation: `y` stops the scan and `n` lets it continue. Pressing `Ctrl+C` two times stops it as well. The plugin's TUI.md warns that a stopped scan cannot be continued and that it usually has no report.